**Q: In the Claude Code extension for VS Code, I often like half of a proposed edit and not the rest. Is it all or nothing?**

No. Claude Code 2.1.275 (September 17, 2026) added accept and reject buttons under each change in the proposed-change diff tab, so you can review an edit one change at a time.

The VS Code extension gained three other things in that release:

- A saved memory could be viewed, edited and deleted inside the Memory dialog.
- An attached image could be sent with no typed text.
- The MCP servers dialog got a Retry link, shown when the server list fails to load.